**Could someone show a minimal agent definition for Claude Managed Agents in TypeScript?**

This one has a name, a model and the agent toolset, with `client` being an instance from `@anthropic-ai/sdk`:

```typescript
const agent = await client.beta.agents.create({
  name: "Coding Assistant",
  model: "claude-opus-5-6",
  tools: [
    {
      type: "agent_toolset_20260401",
      default_config: { enabled: true, permission_policy: { type: "auto" } },
      configs: [
        { name: "web_fetch", enabled: false },
        { name: "web_search", enabled: false },
      ],
    },
  ],
});
```

The toolset's tools are enabled by default here, and the two web tools are switched off individually. Because the permission policy is `auto`, a tool call can pause for approval, which your stream event loop answers. Run this call once, then store `agent.id` for starting sessions.